**Which geo applies when a request names none?**

When requests in a Claude API Workspace leave out the inference geo, the Workspace's default geo is applied, either `"global"` or `"us"`. That default has to be among the permitted geos, so `"global"` can't be the default while `allowed_inference_geos` is `["us"]`. The membership rule is lifted when `allowed_inference_geos` is `"unrestricted"`. The default is set with `data_residency.default_inference_geo` in the beta Update Workspace method, `POST /v1/organizations/workspaces/{workspace_id}`.

```json
{
  "data_residency": {
    "allowed_inference_geos": "unrestricted",
    "default_inference_geo": "global"
  }
}
```